**Q: Minimum Claude Code version for the AGENTS.md fallback?**

It depends on how you run it. Claude Code reads AGENTS.md in a project with no CLAUDE.md starting with version 2.1.277. Some setups need a later release, 2.1.281 or later; Anthropic names running on Amazon Bedrock and running with telemetry off as examples. So a developer on 2.1.279 meets the general requirement, but the same version on Amazon Bedrock falls short of the 2.1.281 that setup needs. Those two cases are given as examples of the setups that need the higher version, not as a complete list.